**How to move a Claude Desktop on 3P configuration to the newer key names**

Claude Desktop 19.28495.0 introduced newer names for six managed-configuration keys. Moving to them is optional: the earlier names have no end date, and later versions of the app accept either name. If you decide to switch, work in this order.

1. **Update the whole fleet first.** Bring every device to Claude Desktop 19.28495.0 or later before you change a name. An older version needs the earlier `cowork...` name. Given a newer one, it leaves the setting unset, and it can turn off other settings too.

2. **Replace each earlier name with its successor.**
   - `coworkEgressAllowedHosts` becomes `allowedEgressHosts`.
   - `coworkSessionRetentionDays` becomes `taskSessionRetentionDays`.
   - `coworkVmDiskSizeGB` becomes `workspaceVmDiskSizeGB`.
   - `coworkVmIpv6Enabled` becomes `workspaceVmIpv6Enabled`.
   - `coworkEDRIntegration` becomes `workspaceVmEdrPackagePath`.
   - `coworkEDRIntegrationVendor` becomes `workspaceVmEdrVendorId`.

3. **Look for settings that appear twice.** A macOS or Windows export from the in-app configuration window can carry one setting under both of its names. Where a single configuration holds both, Claude Desktop takes the value under the newer name, unless that value is blank. Whenever you edit such a file, give both names the same value.

4. **Read the diagnostic report with the old names in mind.** The report lists these settings under their earlier names, so `coworkVmIpv6Enabled` in a report is not a sign that your change to `workspaceVmIpv6Enabled` was missed.

Leave the earlier names in place if a Claude apps gateway serves your Claude Desktop settings.